**Vaults in Claude Managed Agents sessions: credential flow and audit**

A vault is a per-user container of credentials in Claude Managed Agents. When a session is created with the vault's ID in `vault_ids`, everything the agent does against the Model Context Protocol (MCP) service, GitHub for example, flows through the credential in that vault. The agent never sees the token itself. The vault's `metadata` dict, where an internal user ID typically goes, links the activity to one specific end user for auditing in your own systems.